**How an LLM Judge Scores End-to-End RAG Answers**

Retrieval Augmented Generation (RAG) lets Claude answer questions from an internal knowledge base. The Claude Cookbook guide on RAG, published July 2, 2024, measures the final answers of such a system with an end-to-end evaluation. A judge model receives two texts for each question: the Generated Answer that the pipeline produced and a reference called the Correct Answer. In the recorded run, Claude 3 Haiku generated the answers and Claude 3.5 Sonnet judged them.

The judge writes its reasoning first and its verdict second:

```
<content>
<explanation>The Generated Answer is correct. ...</explanation>
<is_correct>true</is_correct>
</content>
```

Accuracy is printed while the questions are being processed, in lines such as `Processed 70/100 questions. Current Accuracy: 0.7571`.

A verdict of true depends on substance. The Generated Answer must convey what the Correct Answer conveys, contradict nothing in it, and leave out no critical information. Rephrasing is acceptable, and so is extra detail that is consistent with the reference.

A verdict of false follows from several kinds of failure: a critical detail is omitted, a required step is swapped for a different one, or the answer describes another access path, such as Anthropic's direct API when the question concerned Bedrock. The verdict is binary, so an answer that is only partly right is scored false.

Extra material has a limit. In the recorded run, Claude 3.5 Sonnet rejected one answer that contained the right core point, because that point was mixed with unverified claims that could have been misinformation about the documentation.